**My parser for the Compliance API security posture endpoint throws on any `status` string it doesn't know. The enum is fixed, right?**

It isn't fixed. Anthropic can add new values to a control's `status` in the response from `GET /v1/compliance/organizations/{organization_id}/security_posture`, so throwing on an unfamiliar one will eventually break your client. When you meet a `status` you don't recognize, count that control by its `rating` instead.

The two fields are related: `rating` is the control's overall result (`descriptive`, `failed`, `not_attested` or `passed`), and `status` gives the reason the control has that rating. The `rating` list can also grow, and an unknown `rating` should be read as not passed.